Aiko maintains the event calendar for a nonprofit and wants to know exactly which actions Claude could take on her webinars and their time slots. She is especially curious whether anything can be removed as well as created.

The Livestorm plugin's listing in the Claude marketplace names its tools, each prefixed with `livestorm_`. Eight of them concern events and sessions:

```
livestorm_create_event
livestorm_get_event
livestorm_list_events
livestorm_delete_event
livestorm_create_event_session
livestorm_get_session
livestorm_list_event_sessions
livestorm_delete_session
```

The names show four kinds of action for both events and sessions: create, get, list and delete. So Aiko's answer is yes, since `livestorm_delete_event` and `livestorm_delete_session` are both on the list. An event can hold more than one session, as in the listing's example of a demo with a morning and an afternoon session.